**One limit for reasoning and reply**

A developer who wants `claude-opus-5-6` to reason through a bug before replying must plan for tokens spent on that reasoning, since it draws from the same `max_tokens` allowance as the answer. The Python SDK request below leaves room for both with a limit of 16000.

```python
client = anthropic.Anthropic()

prompt = "Why does this loop skip the last item? ..."

response = client.messages.create(
    model="claude-opus-5-6",
    max_tokens=16000,
    thinking={"type": "adaptive"},
    messages=[{"role": "user", "content": prompt}],
)
```

The Messages API setting that asks for the reasoning is `thinking` with the type `adaptive`.